**"Delete connection": removing a Claude or Console SSO connection**

"Delete connection" removes the single sign-on (SSO) connection of a Claude or Claude Console organization. To use it, click "Manage SSO", select "Delete connection" under Danger zone, and type DELETE CONNECTION to confirm. The action can't be undone, and it signs out everyone with an email address on the organization's verified domains. Those people can sign in via email link until Require SSO is turned back on. Turn off "Require SSO for Claude" and "Require SSO for Console" beforehand if they are on, or people can be blocked from signing in until the change takes effect.